"Who changed this agent, and when?" is a question that nobody at a meal-kit delivery company can answer, because its Claude workspaces and agents were set up by hand. Its servers and networks already live in reviewed Terraform files, and the infrastructure lead wants the Claude setup there too.

Anthropic launched a Terraform provider in beta on December 3, 2026, for managing Claude Platform resources as code. It is installed from the Terraform Registry with the source address `anthropics/anthropic`.

At launch it managed two groups of resources:

- Organization resources, such as workspaces, service accounts, Workload Identity Federation issuers, and federation rules.
- Claude Managed Agents resources, such as agents, environments, vaults, and skills.

The company's workspaces fall in the first group and its agents in the second, so one provider describes both. The provider launched as a beta, which the lead should weigh when planning.